Jitter is a timing offset that Claude Managed Agents (beta) applies to the actual execution of scheduled deployments in order to distribute load. It can reach 15 percent of the interval between runs, with a minimum of 5 seconds and a maximum of 9 minutes. The timestamps in `upcoming_runs_at` do not include it; they reflect the exact schedule as configured.